# Preflight checklist for a billed timing run on the Claude API

Every request in a timed test of a Claude API application is billed, so four items should be settled before the first one is sent.

**1. An expected cost.** Take token counts from the application's logs, or from its code if there are no logs, and combine them with current Claude API pricing, looked up fresh. A figure labeled "estimated" is an acceptable first answer. Whoever pays approves it before the run, and several runs can share one approved budget. If the spend is declined, work continues on estimates.

**2. The price of the lever under test.** A lever is a change meant to shorten a wait. Eight levers cost extra money:

- fast mode
- pre-warming
- a longer cache duration
- keep-alives
- hedged requests
- concurrent subagents
- a larger model
- a higher effort level

For any of these, write down today's cost per task next to the amount the lever would add, and compare the result with the cost limit. Where nobody has set a limit, the `/claude-api latency-optimize` workflow assumes no extra cost, and it still describes each paid lever with its price.

**3. The credential variable and base URL.** When the test is launched from Claude Code, the shell may hold Claude Code's own values and not the application's. Confirm both against the application's config or code. For an unattended run, if the code doesn't settle which credential and base URL the application uses, the run doesn't happen.

**4. A one-line run statement.** Pick the cheapest run that can answer the question. Then record what will run, how many requests it makes, roughly how long it takes, and the credential variable and base URL confirmed in item 3.